**Our team keeps arguing about which Claude model to use. Is there a structured way to settle it?** *One person wants the cheapest, another wants the fastest, and nobody has written down what we need.*

Writing that down is where the Choosing a model guide begins to help. It's part of the Claude Platform docs, at platform.claude.com/docs/en/about-claude/models/choosing-a-model, and it helps you establish criteria and then pick the right Claude model for your use case. The latest models do differ in ways your criteria can capture. On latency, for instance, Claude Haiku 5.5 is rated fastest, Claude Sonnet 5.6 fast, and Claude Opus 5.6 and Claude Fable 5.2 moderate. Agree on the criteria, then compare the models against them.